**I'm halfway through a billing cycle on Claude Pro, which I pay for on the web, and I've been given a Max gift subscription. If I redeem it now, do I lose the Pro time I paid for? And what am I left with afterward?**

You don't lose it. When a Claude Pro subscriber who subscribes on the web redeems a Max gift, the account is upgraded to the Max plan for the gift duration, and any unused time from the Pro billing cycle is added as account credit. Once the gift ends, your Pro subscription resumes. This describes web subscriptions only; an active subscription through the iOS App Store or Google Play Store must end before a gift can be redeemed.